solstone.me is a paid service used with the solstone connector for Claude. It gives a user's solstone journal, a personal journal kept on the user's own computer, an address that Claude can reach. According to solstone, the service relays what passes through it and cannot read it; in the words of solstone's listing, "it relays what passes and can't read it."